**Search mode in the Claude Code session picker**

Search mode filters the sessions shown in Claude Code's session picker, the interactive list opened by `/resume` or `claude --resume`. Typing `/` enters it, as does typing any printable character other than `Space`, `j`, or `k`. Search mode also accepts a pasted pull request or merge request URL from GitHub, GitHub Enterprise, GitLab, or Bitbucket, and it finds the session that created that request.